Choosing between push-based and pull-based integration for a Claude ticket router comes down to your support ticketing system and the APIs it provides. Push-based integration has that system trigger your routing service by sending a webhook event. Pull-based integration has your code pull the latest tickets from it on a schedule. Both designs interact with the ticketing system, and what it offers decides which one to use.